# Case study: what automated cost search did on tau2-bench retail

The Claude API skill gives Claude Code two commands for lowering cost. The first profiles token use and applies the cost levers in order, starting with caching. The second searches for a cheaper configuration and runs in the directory containing your evaluation.

```text
/claude-api cost-optimize
/claude-api hillclimb
```

Anthropic tested both on the tau2-bench retail benchmark, using earlier models throughout. The cache breakpoints from `cost-optimize` lowered cost per task, and the pass rate slipped by less than identical runs differ among themselves.

The two searches were less clear-cut. One began at Claude Opus 5 and arrived at Claude Sonnet 5 at `low` effort, 61% cheaper and within 2 points. Effort and model changes produced the savings, and prompt edits gave no durable gain. The result stayed inside the pass-rate band fixed beforehand by just a fraction of a task, and it finished under the stricter floor that the search applied to its own verdicts. The other search began from the lower-cost model at default effort and adopted no change.

Margins this thin explain the two settings that make a search trustworthy. A held-out split, never read by the search, is where adoption gets judged; it exposes changes that fit only the tasks already seen. Repeating the baseline before the first change supplies a noise bar, since identical runs of one starting configuration varied by several tasks.

The prompt-edit result is separate from the prompt audit lever. Auditing a prompt against the current model saved 14% on both upgrades tested, with fewer tool rounds, no quality cost and a gain on one. Upgrading the model itself saved up to 40% on typical workloads, though two upgrades cost more in some tests.